**Q: My parser treats `skill_version` in Compliance API activities as "the skill's current version." A colleague says that's wrong. Who's right?**

Your colleague is right. In the `GET /v1/compliance/activities` feed, the meaning of `skill_version` is tied to the event that the activity records:

- On `claude_skill_created`, it is the version that was created.
- On `claude_skill_deleted`, it is the latest version at the time of deletion.
- On `claude_skill_replaced`, it is the version after the replacement.
- On `claude_skill_security_scan_completed`, it is the version that was scanned.

Interpret the value together with the activity's `type`. The field is an optional, nullable string on all four, and `claude_skill_enabled` and `claude_skill_disabled` don't have it at all.